A senior analyst reviews a colleague's estimate claiming that automation would eliminate all of a support team's ticket-sorting hours. The figure looks too good, and she wants a consistent way to write up each idea.

The `ai-readiness` skill, found in the private-equity plugin of Anthropic's anthropics/financial-services repository, sets a fixed format. For each leverage point, meaning a place where AI could help a portfolio company most, Claude captures three things in one line. It states what the change replaces. It gives the FTE-hours (full-time-equivalent staff hours) per week saved, assuming 30-50%, not 100%. And it says whether the tool can be bought off the shelf or needs a light build. Applied to her colleague's case, the savings would be cut to between 30% and 50% of those hours.